**A `skillOverrides` example with two skills**

`skillOverrides` in Claude Code's settings.json can give each skill its own visibility value. In the configuration below, `"name-only"` makes Claude Code list the `legacy-context` skill to Claude by its name alone, without the description. The value `"off"` hides the `deploy` skill from Claude and also from `/` autocomplete. Neither skill's `SKILL.md` has to change.

```json
{
  "skillOverrides": {
    "legacy-context": "name-only",
    "deploy": "off"
  }
}
```